**I'm new to Claude Code. Is there a way to keep its plan files in our repo, alongside the code?**

There is: the `plansDirectory` setting. Add it to your team's shared settings file, `.claude/settings.json`, which you save at the top of the repository and commit:

```json
{
  "plansDirectory": "./plans"
}
```

With the value `./plans`, Claude Code keeps plan files inside the repository. Since the settings file is committed, people who clone the repo pick up the key too. If that file already holds other keys, such as `permissions` or `hooks`, put `plansDirectory` next to them at the top level, and leave out any explanatory comments, since Claude Code doesn't accept comments in a settings file.